The `enterprise` group requested in the Model Context Protocol (MCP) community served as the example of scope overlap in SEP-1302, the governance proposal created on 2025-08-05 to formalize Working Groups and Interest Groups. Its stated motivation at times sounded like it might be just another flavor of the `hosting` group. A distinction was eventually settled on that made clear one was not a direct subset of the other.